# Postmortem: the report digest that produced no sessions, then silent ones

**Background.** A nightly job used Claude Managed Agents to summarize engineering reports. It created one session per project and placed the reports in `initial_events`, the list of events submitted with the create request, as file-sourced `document` content blocks.

**First failure.** One project had 130 reports, and the job spread them over three `user.message` events. The request returned 400. The limit of 100 file-sourced `document` blocks is counted over the entire list, so dividing the blocks among events changed nothing. A separate ceiling applies to size: a request body above 32 MB returns 413.

**Wasted cleanup.** The on-call engineer searched for a half-built session to delete and found none. Validation of `initial_events` is all-or-nothing, so a rejected request creates no session. The same holds when a single event breaks the per-event content rules, which match those of the send-events endpoint.

**Second failure.** A quick patch filtered out projects' oversized batches and sometimes left the list empty. An empty array counts as omitting the field. Those sessions were registered as `idle`, no work began, and their sandboxes were left to be provisioned on first need. Sessions with a non-empty list were created in `running` as usual, with the agent loop started.

**Third surprise.** The job's log showed blank event IDs because it looked for them in the create response. The events had been stored in list order, with server-assigned IDs, before the call returned, but the response does not echo them.

**Fixes adopted.**
- Count file-sourced `document` blocks across the whole list and measure the body before sending.
- Skip session creation when there is nothing to send.
- Fetch IDs with `sessions.events.list(session.id)`.